A property manager's work is spread over common business apps, an obscure supplier website, and a folder of spreadsheets on her Mac. She needs to know how an AI agent could reach each one. Claude Duet, Anthropic's proactive agent for work, has several routes. For business tools, it connects through the Claude Marketplace, which had over 15,000 connectors and plugins as of Anthropic's December 10, 2026 announcement. For a site with no connector, which may be the case for the supplier's, Claude Duet can use its own remote browser. Two more options depend on her choice. She can opt into computer use on the Mac, or she can give Claude Duet read-only access to files she picks, such as those spreadsheets.